The equity-research earnings command in Anthropic's anthropics/financial-services repository builds its report by loading a skill, named in Step 3 of its workflow:

```
skill: "earnings-analysis"
```

Under that step the command lists five stages of work: data collection, beat/miss analysis (comparing results with consensus and expectations), key metrics analysis, chart generation, and creation of the report itself.